A film post-production house is giving Claude access to its render queue tools. The team has decided to issue the connection's server certificate itself, and its internal tooling exports the certificate and key together in one binary file.

That export needs to be reshaped. For an MCP tunnel in Claude Enterprise, a server certificate that the organization issues is supplied as two files, and both are PEM-encoded:

```
tls.crt
tls.key
```

The developer should export the certificate and the key in PEM form under those names, with no passphrase on the key.

The file rule belongs to the server certificate requirements, which apply only when the organization issues the server certificate. This team does issue it, so the rest of that set applies too, including a direct signature from a certificate authority (CA) that is active on the tunnel.